**Mid-conversation system messages and the prompt cache**

A mid-conversation system message is a message with `{"role": "system"}` that you append during a conversation on the Claude Messages API. On models that support it, this message lets you change instructions or tools while keeping the prompt cache. Prompt caching reuses a previously processed prefix of the prompt, so that prefix has to keep matching. Leave the `tools` array and the top-level system prompt exactly as you first sent them, and put the change in the appended message. Claude Sonnet 5 does not offer this message type.